# Worked Example: Investigating an Incident in a Large Typed Codebase

A developer is tracing a production incident in a large codebase written in a typed language. Four Claude Code features come into play as the day goes on.

**Finding the code.** At first Claude reads many files to learn where a suspect function is defined and used, and grep is slow and imprecise at this size. The developer installs a code intelligence plugin for the language. With a language server connected, Claude navigates by symbol, jumps to the definition instead of reading the entire file, and receives diagnostics such as live type errors.

**Showing progress.** Teammates want to follow along, and terminal text is a poor way to share a sequence of events. An Artifact solves this by publishing session output as a private, interactive web page. Here it holds an incident timeline that updates as Claude investigates.

**Coordinating two sessions.** The developer is running a second session that builds a feature on the same function. When the first session changes that function, the second needs to know right away. Cross-session messaging lets Claude deliver a message from one of the developer's sessions to the other, warning that the change breaks what the feature depends on.

**Checking everywhere else.** The last question is whether the same flaw exists elsewhere. A subagent is an isolated worker that returns a summary, but a whole-codebase audit outgrows a handful of them, and the developer wants the findings cross-checked. That calls for a dynamic workflow: Claude writes a script that runs many subagents in the background, has a second set of agents verify each finding, and returns a single result.